A developer forwards a screenshot to Nadia, the on-call Linux administrator. Claude Desktop shows `Couldn't start Claude Code on <host>` with the text "Send the details to your IT team so they can fix the settings file on `<host>`." The details hint at a permissions fix, and she is about to type `chmod`.

She should stop there. In SSH remote sessions, this card means the remote server (Claude's SSH helper on the host) starts no new engines until `/etc/claude-desktop-ssh/settings.json` and the folders above it meet the conditions for setting the time limit on the host.

Running `chown` or `chmod` on the existing file is the wrong repair, even where the details suggest it, because an account that has the file open can still write to it. Nadia reads **View details** and checks in order: contents, file system, ownership of `/` and `/etc`, then folder replacement.